**Shutting down the VM was only a third of the job**

A podcast network runs its show-notes agent on self-hosted Claude Managed Agents, with its own workers on virtual machines. After a suspicious session, an admin powered down the VM and asked whether anything was left to do.

With your own workers, stopping the container or VM that runs the session's tools is the first of three steps, and all three come after pausing the session's agent:

1. Stop the sandbox. On Kubernetes, also stop any pod of the session that shows `Terminating`.
2. Force-stop the session's work item, which is its entry in the environment's queue.
3. Revoke and replace the credentials that the sandbox could read.

The admin still owes steps 2 and 3. He should also confirm that the agent is paused, because a new sandbox can otherwise repeat the tool call.